**Q: The five audit agents in the Antwork plugin only analyze, right? They're read-only?**

Correct. Each of the five audit agents in the Antwork social-media plugin for Claude is described as a read-only analysis agent for the Antwork audit. Their names are `antwork-cadence`, `antwork-content`, `antwork-growth`, `antwork-performance` and `antwork-voice-analyst`. Each agent owns one dimension of the audit, meaning one area of review: Cadence & Timing, Content Quality, Platform Coverage & Growth, Performance and Voice Consistency, in the same order as the names above.